**Raw HTTP to the Claude API from Java: carrying the trace in headers**

Not every Java codebase uses the Anthropic SDK; some build HTTP requests to the Claude API by hand or through a different client. Those requests can still tie API spans to the application's OpenTelemetry traces, provided the headers carry the trace context of the active span. The application puts it there itself, with the `inject` method of `W3CTraceContextPropagator`.

```java
try (Scope scope = span.makeCurrent()) {
    W3CTraceContextPropagator.getInstance()
        .inject(Context.current(), requestBuilder, HttpRequest.Builder::header);
    // ... send the request ...
}
```